**`File is not valid UTF-8` (Claude Code tool error)**

`File is not valid UTF-8` appears in a Claude Code tool result when Claude points the Edit, Write, or NotebookEdit tool at a file whose bytes can't be decoded as UTF-8. The message lists three causes: a legacy encoding such as Windows-1252, Shift-JIS or GBK, UTF-8 with damaged or cut-off characters, or binary content. Claude Code refuses the change and writes nothing, which leaves the file exactly as it was.